**I'm new to sales and just started using the Common Room plugin with Claude. If my prospect barely shows up in Common Room and a web search finds little too, I figure Claude will still write a generic cold email so I have something to send. Is that right?**

No. When both Common Room and web search return little, the plugin's compose-outreach skill instructs Claude not to draft at all. Claude is told to show only what it found, say what is missing, and ask you for context from a prior conversation or a reason to reach out now. This rule comes from the partner-built Common Room plugin in Anthropic's knowledge-work-plugins repository on GitHub.